**How does our monitoring server read a Claude Code self-hosted runner's health port once the nftables egress rule is on?**

The example rule for a runner on a Linux VM behind the self-hosted Agent Proxy (public beta) has one line for this in its `runner` chain:

```text
ip daddr <monitoring-range> tcp sport 8080 ct direction reply accept
```

Replace `<monitoring-range>` with the address range that reads the health port. If nothing reads that port from another machine, delete the line. The `8080` is the health port, so change it if yours differs, and do the same for the SSH port `22` elsewhere in the chain. To collect session metrics, copy the monitoring line for port `9464`:

```text
ip daddr <monitoring-range> tcp sport 9464 ct direction reply accept
```